**Other places a Claude Code marketplace plugin can come from**

When a relative path, `github` or `git-subdir` doesn't match where a plugin is stored, a Claude Code marketplace entry has four more choices for its `source`. For a git repository on any host, addressed by its URL, use `url`. For a zip file fetched over HTTPS, use `archive`. A plugin published as an npm package takes `npm`. If the plugin's directory is generated by running a command on the installing machine, the type is `command`.